Access to public package registries and code hosts from a cloud sandbox is granted in the environment's networking settings in Claude Managed Agents (beta): type `limited`, with `allow_package_managers` set to `True`. One side effect needs attention. This configuration has no `allowed_hosts` entries, which leaves web search and web fetch with nothing to return. In Python, the settings go in `config`, alongside a `name`, in a call to `client.beta.environments.create`.

```python
config = {
    "type": "cloud",
    "networking": {"type": "limited", "allow_package_managers": True},
}
environment = client.beta.environments.create(name="quickstart-env", config=config)
print(environment.id)
```